Jamal stores the continuation token from a paused reply in a database column that silently cuts off long strings. Each attempt to continue the reply comes back as HTTP 400.

The code in `error.details.error_code` is `resumption_token_invalid`. In the beta Claude Messages API (`POST /v1/messages`), it means that the value sent as `resumption.token` is malformed or was not issued by Anthropic. A truncated token fits the first description, and a placeholder that a tester made up would fit the second.

The remedy is to send the token from the paused response, unchanged. Jamal widens the column, checks that nothing in his storage or queue code trims or re-encodes the value, and passes exactly what the paused response returned into `resumption.token`.